`cloudDns` and `nodeLocalCache` are the `dns` values that go in the `gke` line of `cma-values.yaml` when self-hosted Claude Managed Agents sandboxes are installed on a GKE cluster with one of two DNS setups. The first is for Cloud DNS for GKE, which Autopilot clusters use. The second is for NodeLocal DNSCache and must be paired with `kubeDnsUpstreamIP`.

```yaml
gke: {dns: cloudDns}
```

```yaml
gke: {dns: nodeLocalCache, kubeDnsUpstreamIP: <address>}
```

Get `<address>` from this command:

```bash
kubectl -n kube-system get svc kube-dns-upstream -o jsonpath='{.spec.clusterIP}'
```